Product blurbs for an online pottery shop are written by Claude Opus 5, set to reply directly and at `xhigh` effort. The API refuses, saying that the level "is not supported when thinking is disabled on this model", and the shop's developer has to decide which of the two settings matters more.

The Claude API gives two ways out of this 400 `invalid_request_error`, which affects Claude Opus 5, Claude Sonnet 5.5 and Claude Haiku 5.5 at `xhigh` or `max` effort.

To keep thinking off, lower `output_config.effort` to `high` and leave `thinking` as `{"type": "disabled"}` (or `{"type": "between_tools"}` on Claude Sonnet 5.5).

To let the model think, switch to adaptive thinking by omitting the `thinking` field or by sending:

```json
{"type": "adaptive"}
```